**Q: QuickBooks comes back empty during a business pulse. What shows up in the report?**

The Cash section header stays. The business-pulse skill in Anthropic's small-business plugin tells Claude that when QuickBooks returns an empty response or an error, the pulse (the skill's business briefing) should mark the gap in two places, the Cash section and the appendix:

```
Claude: [QuickBooks returns empty response or error]
        → Cash section header present with: "n/a — QuickBooks unavailable (sync error or auth required)"
        → "Sources unavailable: QuickBooks — returned empty response" in appendix
```

With the gap stated explicitly, the owner can decide whether to reconnect QuickBooks or go ahead with a partial pulse.